**The `requests` body of Create a Message Batch across platforms**

The `requests` array is the body parameter of Create a Message Batch. Each entry pairs a `custom_id`, a developer-provided ID that must be unique within the batch, with `params`, the Messages API parameters for that request. The examples for the Claude API, Claude Platform on AWS and Google Cloud (Anthropic managed) send an identical body:

```json
{
  "requests": [
    {
      "custom_id": "my-custom-id-1",
      "params": {
        "max_tokens": 1024,
        "messages": [
          {"content": "Hello, world", "role": "user"}
        ],
        "model": "claude-opus-5-5"
      }
    }
  ]
}
```